Clinical professors bear professional liability for student work, and records written at the time of each client contact protect them. Should a client later say "no one ever told me" about some point, a dated log entry showing that they were told is the answer. This malpractice-defense argument is made by `/client-comms-log`, the client communications skill in the legal-clinic plugin of Anthropic's GitHub repository anthropics/claude-for-legal.